**Allow API keys to perform sensitive actions** is the exact label of the toggle that creates the API key exception for the Claude Admin API. It sits on the Security page of the Claude Console, at https://platform.claude.com/settings/security. While it's off, no type of API key can perform sensitive actions such as removing a member or changing a role. Once an admin turns it on, API keys can perform them, with some limits for Console Admin API keys. The same access then extends to anyone who comes across a leaked key.